The ip-clause-review skill of Anthropic's ip-legal plugin sets several priorities for Claude's workflow. When the agreement is an employment, consulting, statement-of-work (SOW) or work-for-hire document, the assignment gap check runs first. The review is also meant to test consistency across clauses instead of going only clause by clause. Finally, Claude is told to note jurisdiction implications, with moral rights, work-for-hire, implied license and patent indemnity named as the examples.